**Time as a correctness problem in Claude for Manufacturing**

Claude for Manufacturing is a plugin in Anthropic's GitHub repository anthropics/claude-plugins-official. It offers skills for plant work such as quoting make-to-order jobs, diagnosing breakdowns and reporting the morning numbers, and it is published as a reference implementation that is not actively maintained. Guidance shared across the plugin lives in a file named `absent-is-not-zero.md`, whose theme is that a skill must not read a hole in the data as a fact about the plant.

That file names cross-system timestamp alignment as "the highest-risk correctness issue in this build." Time is classed as a matter of correctness, not of formatting. The explanation is that a misaligned timestamp is "a hole that looks like a value": the field is filled in, yet it cannot be relied on.

The difficulty starts with how systems keep time. Some record local plant time, some record UTC (Coordinated Universal Time), and some are naive, meaning that their timestamps carry no time zone at all. As a result, two systems can describe one and the same event an hour apart, and neither of them is wrong about its own clock.

A skill may also find that the declared configuration says one thing about a system's time while the observed data says another. In that case the instruction is to report the disagreement and not to pick a side. The file's reason is that a real clock skew, a clock that is actually running off, is a finding worth surfacing to the plant's IT.